At a board-game publisher, an agent writes the rulebook for each new title. The developer built a loop around it: read the draft, compare it with a list of requirements, write a complaint, send it back and repeat.

Claude Managed Agents runs that loop itself when the session starts with a `user.define_outcome` event in place of `user.message`. The developer writes a rubric, which states the criteria that the deliverable must meet. The harness then grades each iteration against the rubric, and the agent revises the rulebook until it passes. The optional `max_iterations` field defaults to 3, with a maximum of 20.

```typescript
await client.beta.sessions.events.send(session.id, {
  events: [{
    type: "user.define_outcome",
    description: "Write the rulebook as rules.md",
    rubric: { type: "text", content: "- Covers setup, turn order and scoring" },
  }],
});
```

This TypeScript SDK call is the whole kickoff; a `user.message` is not sent alongside it.